**When portfolio-rebalance-review finds no target on file**

The portfolio-rebalance-review skill in Anthropic's Claude for Financial Advisors plugin handles a household with no allocation target by offering the lineup of BlackRock Advisor Center, provided that platform is connected. Claude shows candidate model families and risk profiles, and the advisor chooses; Claude is never to select a model or risk profile for them. The drift table and each figure derived from it are then labeled "vs. advisor-selected illustrative model [name] — not a client IPS", and the label follows into the memo and the Executive Summary. If the advisor declines or the platform isn't connected, Claude asks for target bands.